Two blockers appear in a status update from a developer at a streaming-radio company: "I'm not an Organization Admin, and we haven't provisioned a bucket." The playlist-blurb writer runs on Claude Models on Google Cloud (Anthropic managed), and the goal is to have its data encrypted with a key that the company holds.

Neither item blocks a customer-managed key on that platform. The role needed there is `roles/claude.admin`, in place of Organization Admin, and a bucket isn't required to use a key.

The path starts in the Google Cloud console: open the Claude Console from there, then follow the steps for your own key under "Add cloud resources." The organization still needs access to customer-managed keys, and attaching a key is permanent, so it can't later be detached or swapped for a different one.